An enzymologist records absorbance repeatedly as a reaction proceeds and needs to store the whole curve rather than one number.

In the Allotrope Simple Model (ASM), a JSON-based standard for instrument data, multi-dimensional array data goes in a data cube. The schema overview in the instrument-data-to-allotrope skill, part of Anthropic's bio-research plugin, shows two objects. `cube-structure` declares `dimensions` and `measures`, each with an `@componentDatatype` and a `concept`. `data` holds the matching arrays of values:

```json
{
  "cube-structure": {
    "dimensions": [{"@componentDatatype": "double", "concept": "elapsed time"}],
    "measures": [{"@componentDatatype": "double", "concept": "absorbance"}]
  },
  "data": {
    "dimensions": [[0, 1, 2, 3, 4]],
    "measures": [[0.1, 0.2, 0.3, 0.4, 0.5]]
  }
}
```

Her time points go in the `dimensions` array under `data`, and her absorbance readings go in `measures`.